**Activity** and **You** are run counts on a Claude plugin's page, available on Team and Enterprise plans. **Activity** is an organization figure that gives the number of runs in the last 30 days. **You** gives the number of your own runs in the last 90 days, and it appears when you open the plugin from your own list. If the plugin's page has a **Skills** tab, that tab also shows each skill's runs in the last 30 days.